PwC is cited in Anthropic's article on the Enterprise AI Transformation Guide for Retail for one figure: 88% of executives planned to increase AI investment that year. The number is PwC's, and Anthropic follows it with an argument of its own, that for retailers investment alone is not the bottleneck. The article points instead to fragmented technology stacks, seasonal demand cycles and scarce teams.